**`"log_only"` delete propagation**

`"log_only"` is a value of the Python `EnvironmentWorker` option `memory_sync_deletions` (`memorySyncDeletions` in TypeScript) for Claude Managed Agents (beta) self-hosted sandboxes. The worker performs the same checks as under `"enabled"`, but where `"enabled"` would delete a file from the memory store, this mode just writes a log entry. It serves as an audit step before relying on `"enabled"`.